**Letting a sandboxed tool write outside the project in Claude Code**

A build tool or `kubectl` running inside Claude Code's sandbox sometimes has to write somewhere that isn't the working directory, the per-user temp directory, or a directory added through `--add-dir`, `/add-dir`, or `permissions.additionalDirectories`. The setting that opens such a location is `sandbox.filesystem.allowWrite`. Some locations are poor choices for it: shell startup files, system configuration, and directories on `$PATH` can all hold code that later executes outside the sandbox, so keep them off the list.